A `char_location` citation describes where a quoted passage sits in a plain text document sent to the Claude API with citations enabled. It holds `cited_text` (the passage), `document_index` and `document_title` (which document), `start_char_index` (0-indexed), and `end_char_index` (exclusive). The `cited_text` field is not counted toward output tokens.

```json
{
  "type": "char_location",
  "cited_text": "The exact text being cited",
  "document_index": 0,
  "document_title": "Document Title",
  "start_char_index": 0,
  "end_char_index": 50
}
```

These values cover characters 0 through 49.